# Conditional checks in distributed commands: fall back, warn or stop

Several templates in the marketplace guide of the plugin-dev plugin's command-development skill (anthropics/claude-plugins-official) open a Claude Code slash command with a condition. The outcomes differ: one check falls back to defaults, one warns and carries on, and one ends the command.

The configuration check falls back. After declaring its default settings, the command tests for a user file with `if [ -f ".claude/plugin-name.local.md" ]`. That file keeps the user's settings in YAML frontmatter. When it exists, each value is pulled out with a short shell pipeline, as in this line for the `verbose` setting:

```bash
VERBOSE=$(grep "^verbose:" .claude/plugin-name.local.md | cut -d: -f2 | tr -d ' ')
```

A missing file is not an error. The command uses its defaults and tells the user to create `.claude/plugin-name.local.md` to customize them.

The deprecation check warns and continues. In the template, `if [ "$1" = "--old-flag" ]` triggers a warning that gives the version in which the flag was deprecated and the version in which it will be removed. It also names the replacement flag, shows old and new usage, and points to a migration guide. The deprecated behavior still runs afterward, since both flags are handled during the deprecation period.

The version check stops the command. The plugin's version is detected from plugin.json and compared with the minimum that the command requires, which is 2.0.0 in the template. If the plugin is older, the user sees "ERROR: Incompatible plugin version" along with the required and current versions. The message gives `/plugin update plugin-name` as the fix, and the command exits.